No configuration is required for on-demand loading of MCP tool schemas when Claude Desktop on 3P, at version 1.49585.0 or later, uses Amazon Bedrock, Amazon Bedrock Mantle, the Claude API, or Google Cloud's Agent Platform without a custom base URL. In that setup MCP tool search is already active, and Claude Code's experimental beta features stay enabled. An app older than 1.49585.0 starts with tool search disabled on those four providers, and only there is the `toolSearchEnabled` key needed to enable it.